**The company tax officer or accountant as contact for JCT treatment**

A customer's own company tax officer or accountant is the contact for questions about the treatment of Japanese consumption tax (JCT) on Anthropic services. JCT is the 10% tax that Anthropic levies on services provided to Japanese customers effective April 1, 2026. The right contact depends on the nature of the inquiry, and consumption tax treatment is the topic assigned to these people.